A continuous-improvement engineer looks at the floor map in the daily report and wants to know quickly how much of the plant it fails to cover, and for what reason.

The answer is printed directly beneath the map. In the Claude for Manufacturing plugin, the `daily-production-report` skill follows its floor schematic with four lists, and each list carries its count:

- not on the floor plan
- on the plan with no data
- OEE not computable, with the reason
- mapping not confirmed

OEE is overall equipment effectiveness, the figure that colours each machine. A mapping is the match between a label on the drawing and an asset in the data, and it counts only once a user has confirmed it. By reading the four counts, the engineer can tell apart a machine missing from the drawing, one missing from the export, one whose OEE cannot be computed and one still awaiting confirmation.